The number 51500 represents version 5.15.0 of Zoom's Meeting SDK, and it serves as a compile-time threshold for a Linux meeting bot. A build against v5.15.0 or later gets the preprocessor flag `USE_OBF_TOKEN`, while a build against an earlier version doesn't get it from this check. The comparison is made against `ZOOM_SDK_VERSION`, as shown in the testing strategy of the partner-built Zoom plugin's Linux scenarios guide in anthropics/knowledge-work-plugins:

```cpp
#if ZOOM_SDK_VERSION >= 51500  // v5.15.0
    #define USE_OBF_TOKEN
#endif
```